# How one API scope becomes running code in Claude Tag

A Claude Tag Bundle gives Claude tools in the Slack channels and workspaces that it's attached to, and it can load plugins into Claude's sessions there. A plugin brings components such as skills, hooks, and MCP servers. The Claude Tag API, which is in beta (header `experimental-claude-tag-2026-10-21`) and open to Claude Enterprise organizations only, lets an organization manage a Bundle's plugin list from its own systems.

Two operations make up the Bundle plugins endpoints, and each has a matching scope on the Enterprise Admin API key:

| Operation | Python SDK method | Scope |
|---|---|---|
| Get a Bundle's plugins | `client.beta.organization.claude_tag.bundles.plugins.retrieve` | `read:claude_tag` |
| Update a Bundle's plugins | `client.beta.organization.claude_tag.bundles.plugins.update` | `write:claude_tag` |

The second row carries more power than the word "update" suggests. Putting a plugin on a Bundle's list takes `write:claude_tag` and no further permission. Once the plugin is added, its hooks and MCP servers run in the sessions that use that Bundle. The path from key to code is therefore short: whoever holds the key can change the list, and the list determines which plugin code the Bundle brings into sessions.

A third scope, `read:plugins`, is for finding the IDs of the organization's plugins. Withholding it doesn't stop a key from adding a plugin, since the write scope is sufficient on its own. The control that matters is the number of people and systems that hold a key with `write:claude_tag`, and that number should stay limited.

Plugin changes also leave a trace. Changing a Bundle's plugins records an event, which belongs to the Claude Tag Activity Feed events. That event is a record of the change, while limiting the key's holders restricts who can make one.